**Empty-text thinking blocks are complete**

A thinking block with empty text is a whole block: its `signature` holds Claude's reasoning in encrypted form. On models with preserved thinking, such as Claude Opus 5.6, it goes back to the Claude API with everything else in the response's `content` array, complete and in the original order. Serializers, filters, and stream parsers are known to break this, so they deserve a check. One exception exists: an assistant turn that contains a `fallback` block follows its own rule.